A production planner types, "freshness and the rankings, skip OEE this time," and expects to read exactly those parts in the chat, not a condensed overview.

That is what Claude for Manufacturing's shared reply rules call for. The short summary of about 150 words applies to the whole report only. A request that picks sections or skips some is answered in the reply in full, in report order. The same goes for a question, a record the person asked to see, and text to paste. The page may still be saved as well.

Documents someone signs or sends never get the summary treatment: quotes, NCRs (nonconformance reports), 8Ds, RFQ (request for quote) packages and email drafts are always printed in full. So the planner gets the freshness state and the rankings written out, with OEE (overall equipment effectiveness) left out.